Prompt interpretation in Claude Opus 4.8 is literal and explicit, particularly at lower levels of effort, the parameter that trades intelligence against token spend. The model does not infer requests that you didn't make. The upside is precision and less thrash. It generally performs better for API use cases with carefully tuned prompts, for structured extraction, and for pipelines where you want predictable behavior.